**Q: Branding for plugin slash commands: what goes where?**

A template for consistent branding appears in the marketplace-considerations reference of the plugin-dev plugin's command-development skill, which covers Claude Code slash commands meant for distribution. It opens with a titled header and a line placing the command in its plugin suite. After the command's functionality comes a "Need Help?" footer listing documentation, support and community contacts, and a last line gives the plugin name and version.

```markdown
# ✨ Command Name

Part of the [Plugin Name] suite

[Command functionality...]

---

**Need Help?**
- Documentation: https://docs.example.com
- Support: support@example.com
- Community: https://community.example.com

Powered by Plugin Name v2.1.0
```

The names, addresses and version number are example values to replace with your own.